**Q: One of my Code sessions didn't make it to my new device, yet the export's final screen listed no such session as left out. I had imported it into Claude Desktop on 3P earlier and never typed in it. What happened?**

That matches the behavior of exports from versions before 7.37095.0. They leave out a Code session that the import wizard or the automatic copy added, unless you sent a message in it afterward. The export's last screen doesn't list the session, so you get no warning.

To recover it, update the old device to Claude Desktop 7.37095.0 or later, export again with a date range that covers the session, and import the new file on the new device.